# The Get Compliance Group endpoint

Among its compliance endpoints, the Claude API has one that describes a single group. Get Compliance Group is called as `GET /v1/compliance/groups/{group_id}`. The caller names one group by its ID, and the API answers with that group's details.

A successful call returns status 200 and a JSON object with seven fields: `id`, `created_at`, `description`, `name`, `roles`, `source_type` and `updated_at`. They fall into a few natural clusters. Three fields say which group this is, one says how it was created, one lists its assigned roles, and two record times.

## Identifying the group

The `id` field is a string holding the group identifier. It is written as a tagged ID, as in `rbac_group_012rppKaSVsmTo6NqRDXQXNF`, where the value opens with `rbac_group_`.

Two further strings describe the group in words that a person can read. `name` is the group's name, for example "Engineering Team". `description` is the group's description, for example "All members of the engineering organization". A report meant for people would typically print `name` and `description`, while a program that needs to refer to the group again would keep `id`.

## How the group came to exist

`source_type` is a string that records how the group was created. Its value is either `direct` or `scim`. The "Engineering Team" group used as an example above has a `source_type` of `scim`.

## What remains

The other three fields, `roles`, `created_at` and `updated_at`, hold the role IDs assigned to the group and its creation and last-update timestamps. These three are the fields typed as possibly null, whereas `id`, `name`, `description` and `source_type` are typed as plain strings.